**How to measure context window use on the Claude API**

The context window is the text a Claude model can reference while responding. These steps show how much of it a request takes up.

**1. List what counts.** The whole request occupies the window: the system prompt, the tool definitions, and each message in `messages`, including any tool results, images and documents. Claude's output for the turn is counted as well, and that includes its extended thinking.

**2. Estimate first.** The token counting API gives an estimate of a request's tokens before you send it.

**3. Read the result.** Each response carries a `usage` field that reports what the request consumed.

**4. Add up the input when caching is on.** With prompt caching, the input count is divided among three fields: `input_tokens`, `cache_read_input_tokens` and `cache_creation_input_tokens`. All three take up window space. In Python, given the three numbers from one response:

```python
input_tokens = 2_000
cache_read_input_tokens = 150_000
cache_creation_input_tokens = 8_000

input_in_window = (
    input_tokens
    + cache_read_input_tokens
    + cache_creation_input_tokens
)  # 160,000
```

Reading only the first field here would suggest 2,000 tokens, when the input really fills 160,000.

**5. Compare with the model's capacity.** Most Claude models offer 1M tokens and some offer 200k. The window has to fit the new output along with the history, so the 160,000-token input above leaves 40,000 tokens on a 200k model and 840,000 on a 1M model.